Capture the new value when it is shown, because replacing the Inference hooks signing secret in a Claude Enterprise organization reveals it only once, and the previous secret becomes unretrievable. This secret signs the requests that Anthropic sends to your AI security server. To replace it, go to **Request signing** in the Inference hooks settings and click **Rotate secret**. If the organization has never had a secret, that button is labeled **Generate secret** and produces the initial one.